**The app won't open on a Windows PC**

A translator starts Claude Desktop on his Windows PC and gets the message "Claude could not start". On another morning the app, which Windows normally launches when he signs in, is simply absent, and he sees no error at all.

Both symptoms match a change made in Claude Desktop v5.1231.0 (2026-11-10). That release changed the Windows app so that it can stop at launch when another program keeps using a file that Claude needs. The message "Claude could not start" appears in that case, except when Windows starts Claude at sign-in, where the app stops with no message.

The remedy is the same for both mornings. He closes his other programs or restarts the computer, and then opens Claude again.